A team building on Amazon Bedrock, Claude Models on Google Cloud (Anthropic managed), Claude Platform on AWS or the Claude API can control which tool calls its Claude Managed Agents agents run. Support is in beta on all four platforms and extends to all models. The feature that provides this control over agent toolset, MCP toolset and custom tool calls is permission policies.